# Porting log: moving a long-running agent onto Message Threads

These notes follow a team adding the `thread` field to an existing agent on the Claude Messages API. Message Threads are in beta and need the header `message-threads-2026-08-12` on every request; they keep the conversation on the server so later turns send only new messages.

**Entry 1.** The agent's requests set the `compaction` parameter. With `thread` present they return a 400, because compaction on demand is not available on threads. A second code path sends a `compaction` block with the `compact-2026-09-04` beta header, and it is rejected with a 400 too. Both paths must go before these requests can use a thread.

**Entry 2.** An audit against the unsupported list follows. Threads exclude Message Batches, token counting, compaction and context editing, with `clear_thinking_20251015` plus `keep: "all"` as the single permitted edit. Organizations that have HIPAA readiness or Inference hooks enabled can't use threads. The nightly job built on Message Batches stays unthreaded.

**Entry 3.** A handler is added for the 400 `thread_unsupported_request`. The field `error.details.unsupported` names the feature when it is present, and the choice is to remove that feature or drop `thread`. Any value the code doesn't recognize means dropping `thread`.

```python
def next_step(details, removable):
    # details is error.details; removable is our own set of known values
    feature = details.get("unsupported")
    if feature in removable:
        return "remove the feature and resend"
    return "send without thread"
```

A request sent without `thread` needs the full conversation, `system` and `tools` from the agent's own history.